OpenTelemetry tracing for Claude requests in the `anthropic` Python SDK (beta) can be configured in two places: constructor arguments on `anthropic.Anthropic()` and environment variables whose names start with `ANTHROPIC_OPEN_TELEMETRY`. Reading only your code or only the environment therefore gives part of the picture. To confirm which settings a given client actually ended up with after both were merged, such as whether tracing is enabled and which `content_mode` applies, read `client.open_telemetry`.

```python
client = anthropic.Anthropic()
client.open_telemetry
```